An insurer's policy system was written decades ago. It runs fine, yet every change is painful, and the engineering manager cannot afford an outage from a rushed rewrite.

Anthropic's financial services guide to building autonomous AI agents puts it this way: "Your COBOL systems work—they're just impossible to maintain." It presents AI agents as a way to modernize gradually without risking critical operations.

The guide says COBOL to modern language translation goes beyond syntax conversion, preserving business logic while modernizing the architecture. Claude agents translate the code while doing three other things: understanding embedded functionality, managing version control and generating test suites. For the manager, the described output is translated code that keeps the old system's business logic, with test suites produced along the way.